**How should my MCP server report a failure, and what do I do about the ID if the incoming message is garbage?**

Send an error response. Model Context Protocol (MCP) specification version 2026-07-28 gives it this shape:

```typescript
{
  jsonrpc: "2.0";
  id?: string | number;
  error: {
    code: number;
    message: string;
    data?: unknown;
  }
}
```

The `error` field is required and MUST contain a `code` and a `message`, and the code MUST be an integer. You MAY add `data` with extra information of any type, for example nested errors.

An error response MUST carry the same ID as the request it answers. The one exception is your garbage case: when the request was malformed and its ID couldn't be read, the requirement doesn't apply.